Many US-only B2B companies hear that they "should probably care about GDPR", and that advice alone does not show the regulation applies to them. The question to ask is whether the company actually has EU data subjects. For this reason Claude is told "Don't assume GDPR applies" when it interviews a privacy team under the cold-start-interview skill, part of Anthropic's privacy-legal plugin in the claude-for-legal repository.